An operations director named Paolo noticed that his team discusses bugs in Slack, then someone copies the thread into a separate tool to ask Claude for help. He wanted people to reach Claude where the conversation already happens, under the company's control rather than through individual setups.

Claude Tag matches that description. It is an organization-managed @Claude in Slack, and it runs on the same cloud infrastructure as Claude Code cloud sessions, the sessions that by default run on infrastructure Anthropic manages instead of on a developer's machine.

Two points decide it for Paolo. First, the organization manages it, which fits his wish for central control. Second, it lives in Slack as @Claude, so the team works with Claude from the place they already talk. For tasks started from a browser, phone, Desktop app, or terminal, his developers continue to use Claude Code cloud sessions directly.